**Q: I want my progress display to show the label for what Claude is doing right now. I'm writing Python against the Agent SDK, so the field is just `active_form`, right?**

Reading only `active_form` isn't enough. Accept either spelling, trying `activeForm` first, and check both `TaskCreate` and `TaskUpdate` input:

```python
active = block.input.get("activeForm") or block.input.get("active_form")
```

The `activeForm` value is the active label, the text a tracker displays in place of a task's `subject` while its status is `in_progress`. On a `TaskCreate` `ToolUseBlock`, save it next to the `subject`. On a `TaskUpdate` block, overwrite the stored label only when a value is present:

```python
if active:
    task["activeForm"] = active
```

When a task has no label, fall back to showing its `subject`.